A product manager named Owen cannot see why adding one chip to a board takes his electrical engineer so much reading. The chip has been chosen, so what is left to do? What remains is building a reference design, an important task for electrical engineers. As Anthropic's December 12, 2025 article on Diode Computers explains, a designer who wants to use a certain chip relies on hundreds of pages of documentation to learn what components the chip needs to be operational. A typical chip might require up to a dozen ancillary parts, such as resistors, capacitors and inductors. Well-structured information on how to wire those parts up can be sparse. Owen's engineer is therefore working out both which supporting parts the chip needs and how they connect.